**Glossary: names in Claude Files API code written with the Anthropic PHP SDK**

In each entry, `$client` is an Anthropic PHP SDK client.

**`$client->files`.** This is the entry point for the Files API, which stores a file so that Claude messages can refer to it by ID. The Files API is out of beta, so calls need no beta header. SDK version 0.43.0 or later is required.

**`FileParam`.** The class `Anthropic\Core\FileParam` describes the data passed to the `file:` argument of `upload()`. It is imported with `use Anthropic\Core\FileParam;`.

**`FileParam::fromResource()`.** This method wraps an open file handle, which is how a file on disk is uploaded. The wrapper is necessary, since a bare `fopen()` handle given to `file:` raises a `TypeError`.

```php
$file = $client->files->upload(
    file: FileParam::fromResource(fopen('upload_me.txt', 'r'), contentType: 'text/plain'),
);
```

**`FileParam::fromString()`.** This method builds the argument from data that a variable already holds. It takes the content, a file name and a content type.

```php
FileParam::fromString($content, 'name.txt', contentType: 'text/plain')
```

**`contentType:`.** Both `fromResource()` and `fromString()` accept this named argument. A text file uses `contentType: 'text/plain'`.

**`id`.** The object that `upload()` returns has this property, read as `$file->id`. It identifies the uploaded file.

**`fileID`.** This key carries the ID inside a message. It belongs to the `source` array of a `document` content block, next to `'type' => 'file'`.

```php
['type' => 'document', 'source' => ['type' => 'file', 'fileID' => $file->id]]
```

The two spellings are easy to confuse: the upload result exposes `id`, and the content block expects `fileID`.